**Protecting a long-running program on a Claude Science SSH machine**

A program left running in `tmux` on an SSH-connected machine can break if the Python or R packages it depends on get deleted. To prevent that, have Claude create a separate environment for the program before you launch it. The risk comes from Claude Science's disk cleanup: where SSH chats don't share package environments, starting a chat can remove packages belonging to inactive chats. Work files aren't deleted. Claude puts the packages back when you go back to an affected chat, but packages you added through shell commands aren't reinstalled.